**Q: I've always read the MCP auth spec as a closed list: if a scenario isn't written there, it's forbidden. Is that the intent?**

SEP-1046 argued otherwise. This Model Context Protocol (MCP) proposal, created on 2025-07-23, treated that as a common question and called for the authorization specification to say that implementers may implement other authorization scenarios beyond those it defines. The emphasis was that the specification sets baseline requirements. As further guidance for implementers, SEP-1046 also called for the specification's overview to describe the different authorization flows and when each one is applicable. Keep in mind that SEP-1046 is preserved as a historical record of the accepted design, and the authoritative wording is in the current MCP specification and its changelog.